**After adding `user_profile_id` to our Amazon Bedrock requests for Claude, a few of them started coming back with a `400`. Those IDs were truncated by a database column. Is that the likely cause?**

It could well be. On the requests that can carry a user profile ID, Amazon Bedrock rejects a malformed ID with a `400`, and on Bedrock the ID goes in the request body. Fix the column so that the full ID of each user profile you created gets stored and sent.

Keep in mind that the requests which succeeded aren't validated by their success. On Amazon Bedrock, a successful response doesn't confirm that the ID matches one of your user profiles, so check those stored values as well.